**The Claude-is-on safeguard and its exception**

The Claude Tag API (beta, Claude Enterprise organizations only) usually refuses to remove a Slack channel while Claude is on in it, which protects channels in use. The normal preparation is therefore to set the channel's `enabled` setting to `false`. One exception applies. With a restricted compliance configuration, zero data retention being one example, `enabled` can't be changed, so the only preparation in that step is finding the `slch_` ID, and the removal works even with Claude on.